A support-tooling engineer deletes old tool output from her agent's message list with a hand-written filter. She wants the newest results preserved and worries that a built-in option might wipe what the agent just fetched.

Tool-result clearing on the Claude API handles this. It drops old, re-fetchable tool results and retains the record that each call was made. Its `keep` value sets what survives, as the Claude Cookbook context engineering notebook (March 20, 2026) shows: when clearing fires, the last `keep` tool uses before it hold on to their results, and older results are replaced with placeholders. Calls made at or after the turn of that clearing are not affected by it.

Suppose her agent has made ten tool calls and clearing fires with a `keep` of 3. Calls eight through ten still have their results, calls one through seven are cleared, and later calls are untouched by that event.